**Q: Say I approved a bid, then the customer's reply reverses the recommendation. My old approval no longer counts in rfq-to-quote, correct?**

Correct, the earlier yes lapses. In the Claude for Manufacturing plugin's `rfq-to-quote` skill, a yes at Gate 2, the bid/no-bid confirmation, covers only the recommendation as shown in `bid_decision_basis`. When an answer flips that recommendation, Claude is told to say that it flipped and explain why. It returns the decision, and the changed line's decision, to `draft`, sets `bid_decision_reset` to what changed, and asks Gate 2 again while naming the change. The skill's rule is direct: "Never quote a line on a yes given before it flipped."